A developer at an online bookstore set every Google Cloud value correctly in an up-to-date `ant` command-line tool (1.43.0 or later). His catalog-tagging script still uses credentials left over from an earlier setup.

In `ant`, several credentials outrank the settings for Claude Models on Google Cloud (Anthropic managed), the Anthropic-operated Claude API reached through a Google Cloud project. Any one of them takes priority, so all must be cleared. They are the API key, auth token and profile variables, plus Anthropic's Workload Identity Federation variables (the last five below):

```bash
unset ANTHROPIC_API_KEY ANTHROPIC_AUTH_TOKEN ANTHROPIC_PROFILE
unset ANTHROPIC_FEDERATION_RULE_ID ANTHROPIC_ORGANIZATION_ID
unset ANTHROPIC_SERVICE_ACCOUNT_ID
unset ANTHROPIC_IDENTITY_TOKEN ANTHROPIC_IDENTITY_TOKEN_FILE
```

Three flags outrank the settings too, and he removes them from the script: `--profile`, `--api-key-stdin` and `--auth-token-stdin`. Afterward, `ant auth status` should list `Google Cloud` as active.